**Dissecting one hostname: `echo.abcd1234.tunnel.anthropic.com`**

Take this hostname apart and you find most of the configuration of an MCP tunnel on Claude Platform (research preview) deployed with Docker Compose.

**The suffix, `abcd1234.tunnel.anthropic.com`,** is the tunnel domain, held in the shell variable `TUNNEL_DOMAIN`. In a manual install you copy it from **Domain** on the tunnel detail page in the Claude Console. After programmatic setup you load it from disk:

```bash
export TUNNEL_DOMAIN=$(sudo cat data/tunnel-domain)
echo "$TUNNEL_DOMAIN"
```

**The prefix, `echo`,** is a route key. The proxy removes the `tunnel_domain` suffix from the hostname and looks up what remains in `routes`, which is why `tunnel_domain` is required. `routes` is a flat map of subdomain to upstream URL and cannot be written as a list. This is the programmatic-access config; the manual example omits `shutdown_timeout`:

```bash
cat > config/mcp-proxy.yaml <<EOF
listen_addr: ":8080"
log_level: info
shutdown_timeout: 30s
tunnel_domain: ${TUNNEL_DOMAIN}
tls:
  cert_file: /data/tls.crt
  key_file: /data/tls.key
routes:
  echo: http://hello-mcp:9000
EOF
```

Inside the container the file sits read-only at `/etc/mcp-gateway/config.yaml`, and `/data` is a read-only mount of `./data`.

**The upstream, `hello-mcp`,** is the sample MCP server, added in either path with `cat >> docker-compose.yaml`. It works in `/app`, mounts `./hello_server.py:/app/hello_server.py:ro`, and runs `sh -c "pip install --quiet mcp && python hello_server.py"`. Your own routes can replace `echo` or join it.

**The server certificate** must carry `*.<tunnel-domain>` in its Subject Alternative Name. A manual install sets this in `data/tls.ext` with `subjectAltName = DNS:${TUNNEL_DOMAIN},DNS:*.${TUNNEL_DOMAIN}`, next to `authorityKeyIdentifier = keyid,issuer` and `extendedKeyUsage = serverAuth`. The file is applied with `-extfile`, since `-copy_extensions` needs OpenSSL 3.0+ and would not work on 1.1.x.